**Q: Why does Claude for Legal bother with a whole trust layer for community skills? Aren't they just prompts someone shared?**

The Claude for Legal README (anthropics/claude-for-legal) gives its reasoning for the trust layer in the `legal-builder-hub` plugin. The community is building legal skills fast, it says, and registries such as LegalOps Consulting's `lpm-skills` and Lawvable already list dozens of them, but nobody certifies community skills. In the README's words, "a lawyer installing a random skill from GitHub is installing code that runs with access to their matter files, their practice profile, and their research connectors." The practice profile is the `CLAUDE.md` file describing the lawyer's playbook, escalation rules and house style.